`bot_notification` is the Zoom Team Chat webhook event tied to user messages. The Team Chat webhook guide in the partner-built Zoom plugin, which lives in Anthropic's knowledge-work-plugins repository, lists two triggers for it: a user sends a message to the bot via a slash command, or a user sends the bot a direct message. Zoom delivers the event as an HTTP POST to the chatbot's Bot Endpoint URL. The guide states its use case as processing commands, integrating an LLM and sending responses.